Step 0 of the `k12-lesson-differentiation` skill, included with Claude for Teachers, is titled "Route". It is silent and runs before anything else. Four items are settled in it: the lesson's subject, the curriculum behind the lesson, whether the Learning Commons Knowledge Graph connector's tools are available in the conversation, and the state where the teacher works. Only after this routing does the skill move to Step 1, where the lesson to be adapted is identified.